**I heard the Solidity Storage Optimizer in Solidity Workbench only shrinks records and does nothing about slots a contract has freed. True?**

That is mistaken. The Claude marketplace listing for the Solidity Workbench plugin gives the Solidity Storage Optimizer two ways of reducing what a contract pays for storage. One is making each record take up fewer slots, which is the part you heard about. The other is reusing slots that have been freed. The listing's own wording is "fewer slots per record, and freed slots reused." A slot here is a 256-bit unit of contract storage. These are the listing's claims about the plugin, and the description attaches no savings figure to them.